**Q: Where do I read up on TestDino, and who do I contact if I get stuck?**

TestDino's documentation is at docs.testdino.com. The guide to its remote MCP server, the hosted service that connects AI coding agents such as Claude Code, Cursor and Codex to TestDino test data, is at docs.testdino.com/mcp/remote. Support is by email at support@testdino.com, and the TestDino Plugins README lists that address alongside the docs under Support. Two related links are the product itself at app.testdino.com and the MCP server's code at github.com/testdino-hq/testdino-mcp.